bunq's Machine Learning Engineering Lead described the European neobank's approach to AI in Anthropic's bunq customer story. "From the very beginning, our goal with AI has been simple: make life easy for our users," the lead said. To achieve that goal at scale, the lead explained, bunq built agentic workflows in which AI works hand-in-hand with code to solve problems.